An analyst tool holds about 100,000 tokens of earnings discussion in each conversation. Its developer wants to know what one late decision to keep that context stored longer would cost.

On the Claude API, moving a conversation's prompt cache (its stored prefix) from the 5-minute to the 1-hour duration made the first 1-hour request that added a turn rewrite the whole prompt. Anthropic priced this from `usage` fields at list prices, at just over 100,000 tokens with `max_tokens` at 16:

| Model | First 1-hour request | Turn that read the cache |
| --- | --- | --- |
| Claude Fable 5.1 | $2.01 USD | $0.026 USD |
| Claude Opus 5.5 | $0.80 USD | $0.020 USD |
| Claude Sonnet 5.5 | $0.40 USD | $0.010 USD |
| Claude Haiku 5.5 | $0.10 USD | $0.005 USD |

Claude Haiku 5.5 is at its long context prices. Picking the duration at the first request avoids this mid-conversation rewrite.